Developers and AI agents who need a cryptographic inventory that works locally are the stated audience of one plugin in the Claude marketplace. According to its listing, the inventory places two things inside the CBOM (cryptographic bill of materials): coverage that can be verified and its own limits. That plugin is called Qrp, and its marketplace page is claude.com/marketplace/plugins/qrp.